A freelance front-end contractor is asked to fix a client's site where calls to Zoom's embedded script keep failing with exceptions. The Contact Center troubleshooting guide in the Zoom plugin, a partner-built Claude plugin in anthropics/knowledge-work-plugins, gives three steps for Campaign SDK methods that throw. Step one is to add a ready gate before method calls, meaning the code waits for `zoomCampaignSdk:ready`, because calling methods earlier than that event is a likely cause. Step two is to validate the key, the environment and the script URL; an invalid API key or missing campaign configuration is also a likely cause. Step three is to validate the CSP (Content Security Policy) and domain allow lists, since the script may be blocked by CSP, ad-blockers or the tag-manager path.